**Checking a Message Batch's status and timestamps in Python**

When you need to know whether a Message Batch has finished, when it was created, when it ended or when it expires, read `processing_status`, `created_at`, `ended_at` and `expires_at` on the batch object, which also carries its `id`. A summary built from these fields comes ahead of result handling in the Claude Cookbook's October 8, 2024 example for the Message Batches API. In the Anthropic Python SDK, that object comes from passing the batch ID to `client.beta.messages.batches.retrieve`, a method under `client.beta`.

```python
import anthropic

client = anthropic.Anthropic()
batch = client.beta.messages.batches.retrieve(batch_id)
print(batch.id, batch.processing_status)
print(batch.created_at, batch.ended_at, batch.expires_at)
```